**Minimum Claude Desktop version for Auto mode on Foundry after the February 2027 change?**

Version 19.9903.1 or later, on every device. For Claude Desktop on 3P with Microsoft Foundry, finish the update before Claude Code's built-in Auto mode safety check ends on February 16, 2027, at 10 AM Pacific Time (18:00 UTC). After that, turns in Auto mode can fail on earlier versions.

Order matters if you install Claude Code on SSH hosts yourself: update those hosts first. The update is one of two preparations. The other is confirming that the provider reviews actions for each model your users can select.